**Middleware and lazy tool input parsing in the TypeScript Vertex SDK**

Middleware support was added to the client of the Anthropic TypeScript Vertex SDK, Anthropic's TypeScript package for Google Vertex, in version 0.17.0 on 2026-06-05. The next feature release, version 0.18.0 on 2026-06-18, changed streaming: the SDK began to parse partial tool JSON input lazily.